# Extended thinking across Claude model generations

Extended thinking in the Claude Messages API is controlled by the `thinking` field of the request body. The field takes two styles. Adaptive thinking is written `{"type": "adaptive"}` and carries no token budget. Budgeted thinking is written `{"type": "enabled", "budget_tokens": N}` and names a number of tokens. The style to use depends on the model.

Adaptive thinking is the recommended style for Fable and Mythos 5, 5.1 and 5.2, for Opus 4.6 and later, and for Sonnet 4.6 and later. Models older than Opus 4.6 and Sonnet 4.6 use the budgeted style, which has two limits: N can be no smaller than 1024, and it must stay below the request's `max_tokens`.

Among the adaptive models, leaving `thinking` out of the request means different things:

| Model | Request with no `thinking` field | Can thinking be disabled? |
| --- | --- | --- |
| Opus 4.7, Opus 4.8 | No thinking | Omitting the field already leaves it off |
| Claude Opus 5 | Adaptive thinking | Yes, at effort `high` or lower |
| Claude Opus 5.5, Claude Opus 5.6, Claude Sonnet 5.6 | Adaptive thinking | No |

Claude Opus 5 thinks by default, so an omitted field and `{"type": "adaptive"}` produce the same behavior. This reverses Opus 4.8 and Opus 4.7, where a request has to ask for thinking. Effort in the table refers to the `output_config.effort` setting.

Claude Opus 5.6, Claude Sonnet 5.6 and Claude Opus 5.5 go one step further, because thinking is always on for them. They also treat an omitted field as adaptive, but they answer `{"type": "disabled"}` with a 400 error at any effort level, and they answer a thinking budget with a 400 as well.